Someone assembling a bookshelf asks a furniture-assembly helper a question, works for twenty minutes, then asks another. Its developer would like to stop resending the whole chat each time and wonders whether she can also drop her own transcript table.

Message threads, released in beta on the Messages API on November 2, 2026 with the `message-threads-2026-08-12` beta header, solved the first part. The API stored the conversation on the server, so each later request carried only the new messages. The stored copy was short-lived, though. A thread expired 5 minutes after its last request and was deleted no more than 1 hour after its last use. A twenty-minute gap outlasts the 5-minute expiry, so the helper still needs its own transcript to pick up the conversation after a long pause.